A newsletter tool uses Claude to draft weekly industry roundups. Editors complain that drafts miss recent announcements, and they also want to hand over a link and have Claude work from what that page says.

The two complaints point to the web search and web fetch tools on the Claude API. They are for information past Claude's training cutoff, such as news, current events and recent docs, and for the content of a specific URL. Claude issues a search query or a URL, Anthropic executes the request, and the results come back with citations, which editors can use to trace a claim.

Web search and web fetch are server-side tools, running entirely on Anthropic infrastructure. The developer declares them in the `tools` parameter and writes no search or page-retrieval code.